Test results that arrive after Claude has finished speaking still need to be delivered. Anthropic's example Python async tool loop for the Claude Messages API allows as much as 30 minutes for a call marked `"running"` to complete, then sends the late results so the conversation proceeds. It quits if that time passes with nothing finished, and it quits without waiting if no call was running to begin with. These rules are the loop's handling of a response whose `stop_reason` is `end_turn`.